**Q: There's an item called PostToolUse in the Databases on AWS plugin. I assumed it's a check that fires before Claude uses a tool. Correct?**

No, the timing is the other way around. The Claude marketplace listing for Databases on AWS includes a `PostToolUse` component and labels it "Runs after a tool call." It comes into play once a tool call has been made, which matches the "Post" in its name. `PostToolUse` appears under the listing's "What's included" heading, alongside the plugin's other components: Aurora Dsql, Awsknowledge, Cloudwatch and `dsql`. Of those five entries, `PostToolUse` is the one whose label describes when it runs.